`@anthropic-ai/sandbox-runtime` is the npm package of Anthropic Sandbox Runtime (srt), usable as a library as well as a CLI tool. It exports `SandboxManager`, the main sandbox manager, and `SandboxViolationStore`, which handles violation tracking, along with eight TypeScript types for configuration, restrictions and the ask callback.

```typescript
export { SandboxManager } from '@anthropic-ai/sandbox-runtime'
export { SandboxViolationStore } from '@anthropic-ai/sandbox-runtime'
export type {
  SandboxRuntimeConfig,
  NetworkConfig,
  FilesystemConfig,
  IgnoreViolationsConfig,
  SandboxAskCallback,
  FsReadRestrictionConfig,
  FsWriteRestrictionConfig,
  NetworkRestrictionConfig,
} from '@anthropic-ai/sandbox-runtime'
```